**Approvals that `review-crew / people` ignores**

`review-crew / people` is the check in Anthropic's pr-review-crew quickstart that counts human approvals on a pull request. Three kinds of review add nothing to its count. An approval given to an older head, meaning a commit that is no longer the pull request's latest, does not count. An approval followed by the same person's request for changes is taken back. Reviews from bots never count.